# How to localize a product catalog and its help chat with the Claude API

This guide assumes an online shop with thousands of product descriptions to translate and a live chat for customers in several countries.

1. **Rely on Claude's multilingual support.** Claude works in many languages, and its performance in them is strong relative to English. Both the catalog and the chat can be planned around that.

2. **Query the candidate models.** The Models API returns three things for every available model: `max_input_tokens`, `max_tokens` and a `capabilities` object. Read them in code to see whether your longest descriptions fit and which capabilities each model supports.

3. **Send the catalog through batch processing.** Nobody waits on an individual description, so the job suits asynchronous handling. Batch processing accepts many Messages API requests in one batch and bills them at half the standard price.

4. **Decide whether the chat justifies fast mode.** A customer does wait on a chat reply. Fast mode raises output speed to as much as 2.5 times more tokens per second. It carries premium pricing and is restricted to supported models, so confirm that your chat model is one of them.

5. **Pick an effort level for each kind of request.** Effort is the setting that governs how many tokens Claude spends on a response. It trades thoroughness for token efficiency. A question about shipping days can lean toward efficiency, while a detailed product comparison may deserve more thoroughness.

Batch processing changes the price and makes handling asynchronous, fast mode changes the output rate, and effort changes the number of tokens spent.